Claude Platform on AWS serves the beta Respond to Review Case endpoint, which closes a compliance review case of flagged messages with the organization's conclusion, at the host `aws-external-anthropic.$AWS_REGION.api.aws`. The curl request uses `--aws-sigv4` and passes the AWS access key pair with `--user`. It also sends the `x-amz-security-token` and `anthropic-workspace-id` headers.

```bash
curl https://aws-external-anthropic.$AWS_REGION.api.aws/v1/compliance/review/cases/$CASE_ID/respond \
    -H 'Content-Type: application/json' \
    -H 'anthropic-version: 2026-10-21' \
    --aws-sigv4 "aws:amz:$AWS_REGION:aws-external-anthropic" \
    --user "$AWS_ACCESS_KEY_ID:$AWS_SECRET_ACCESS_KEY" \
    -H "x-amz-security-token: $AWS_SESSION_TOKEN" \
    -H "anthropic-workspace-id: $ANTHROPIC_AWS_WORKSPACE_ID" \
    -d '{
          "determination": "no_violation"
        }'
```